Fallback credit exists because a retry on another Claude model must write the conversation to that model's own prompt cache. With the credit, Claude Platform bills the portion that was already cached at the cache read price instead, a price that differs by model. How it is applied depends on the approach. Server-side fallback and client-side fallback both apply it for you. A retry that you write yourself redeems it by sending the token from the refusal.